To keep chat components in sync with stored data, the email agent demo in anthropics/claude-agent-sdk-demos needs to push state changes to clients, announce components to render, and receive actions that components trigger. Its undated UI State and Components Specification, which sets out a design without confirming what shipped, covers these needs with new WebSocket messages. The server sends `ui_state_update` for state changes and `component_instance` for components to show in the chat. In the other direction, the client sends a single new message type, `component_action`.